# Security review questions for cma-dispatcher

`cma-dispatcher` (anthropics/anthropic-cli) passes a CMA session's secret payload to a Kubernetes sandbox pod through `GET /work-item`. It works on the claim path (`sandbox_claim`, a SandboxClaim per session) or the direct path (`direct`, a Sandbox per session).

**Is a stolen nonce enough on the direct path?** Not alone. The `X-CMA-Assignment-Nonce` header must match a live sandbox, compared in constant time, and the request must come from the TCP address of that sandbox's pod while the pod is observed Running. Deleted pods and changed addresses are refused, and unclear cases fail closed.

**Which tokens pass on the claim path?** A Kubernetes TokenReview must confirm audience `cma-dispatcher`, the identity `system:serviceaccount:<namespace>:<sandbox service account>`, and the presence of `authentication.kubernetes.io/pod-uid`.

**Can the dispatcher read nonces back from the cluster?** It may not. The nonce sits in a Secret owned by the Sandbox and read by its fetch container. A restarted dispatcher holds no nonces, and reuse requires holding one, so a handoff to such a Sandbox fails and the item redelivers for as long as its pod, which may be running a turn, still exists.

**Does an old nonce stay valid?** When the dispatcher re-arms a Sandbox by writing a fresh nonce Secret, a pod built before the fetch container was switched to it offers a nonce the dispatcher does not hold and is turned away.

**Can labels be forged?** An existing claim or Sandbox is reused, and set running if suspended, only when it has both `anthropic.com/session-id` and `app.kubernetes.io/managed-by: cma-dispatcher` for that session. Whoever can create claims can label them too, so that check is as trustworthy as the namespace's writers. The dispatcher creates these objects without a lifetime that would delete the session's volume.